**Q: Our teams reach Claude through different clouds. Will one web fetch tool version work everywhere, or do we need to check per deployment?**

Check the Microsoft Foundry deployments. Web fetch, with and without dynamic filtering (Claude running code to trim fetched content before it enters context), is available on the Claude API, Claude Platform on AWS, Claude Models on Google Cloud (Anthropic managed), and Microsoft Foundry.

On Foundry, support depends on the host. A deployment hosted on Anthropic supports all versions, including the latest, `web_fetch_20260318`. A deployment hosted on Azure supports only the basic `web_fetch_20250910`, which means no dynamic filtering, response inclusion or cache bypass. If any team uses an Azure-hosted Foundry deployment, `web_fetch_20250910` is the version that team must request.